Ingrid has just been hired as head of quality at an education startup. She does not yet know enough to ask narrow questions about individual tests, and she wants one broad document on the state of the company's Qase project before her first leadership meeting.

The Quality Supervisor plugin, listed in the Claude marketplace, includes a slash command for a broad look:

```
/quality-report
```

According to the listing, `/quality-report` runs a full Quality Supervisor sweep on a Qase project and produces a consolidated quality report. Consolidated means the findings arrive together in one report. This differs from the plugin's individual components, such as `analyzing-test-coverage` or `triaging-test-failures`, which each address a single kind of question. With the plugin added to Claude, Ingrid runs the command on the startup's Qase project and reads the report it produces.